**Commit message: four fixes to the Claude Tag admin dashboard**

```text
Fix effective-settings view and error handling
```

The dashboard calls the Claude Tag API, a beta open to Claude Enterprise organizations only.

**1. The "effective settings" tab showed stored values.** Its `GET` requests omitted `include_inherited`, which defaults to `false` and returns what a channel or workspace stores. The tab now sends `true` to get the values that apply after inheritance. The Go service calls the parameter `IncludeInherited`, as C# does; Java and PHP use `includeInherited`.

**2. Saves failed with `400` after a first attempt at fix 1.** That attempt attached the parameter to all requests. The API refuses it on setups and updates, whose responses always hold stored values, and it also refuses non-boolean values. It now goes on reads only. An inherited read that returns `503`, meaning the API couldn't read a level, is sent again.

**3. The origin column crashed on sources with no ID.** A source object names the level that a value comes from. `slack_default` (the organization's Slack defaults) and `default` (the built-in default) have no ID field, so the column prints a label alone. A `slack_workspace` source always has a non-null `slack_workspace_id`:

```json
{"type": "slack_workspace", "slack_workspace_id": "slws_011CZkZnWa7xPc3uJfZe5LgT"}
```

Its label now reads "workspace or Grid", since the value can come from settings stored on the workspace's Grid.

**4. The `channel_only` failure had no explanation.** The guest policy `{"type": "channel_only"}` (**Channel only** in claude.ai) has Claude answer with only the channel's own attached Bundles while a Slack guest is present. Setting it returns `400` if it isn't available to the organization, and the form now lists that as a possible cause.